Picture a coordinator agent in Claude Managed Agents (beta) that lists a summarizer agent, and a developer who has just improved the summarizer's prompt. The coordinator still gets the summarizer at the version it lists. To bring in the improvement, the developer also runs `agents.update()` on the coordinator and resends the list, pointing at the summarizer's new version or leaving the version out. This applies to both places where one agent lists another: `subagents.predefined_agents` and `workflows.predefined_agents`.